Devon, a 2L, has a short gap before his next lecture and wants to get a study tool working, but he doesn't know how long setup will take. The law-student plugin in Anthropic's claude-for-legal repository offers two lengths through its cold-start-interview skill, and the opening preamble asks "Quick or full?"

The quick version takes 2 minutes. It records his year in school (1L, 2L, 3L or bar prep), his current classes, and his bar exam date if one applies. The full version takes 15 minutes and adds more: his default learning style (drill-me versus explain-to-me), his weak areas, past materials such as outlines, graded essays and old exams, professor exam history drawn from what he uploads, and flashcard subjects. With only a few minutes free, Devon can choose quick now, since the preamble notes he can upgrade later with `/law-student:cold-start-interview --full`.